**Comparison: Design Tokens and Component Updates in Tseha**

Tseha, listed in the Claude marketplace as Tseha.io, gives Claude several kinds of information about an organization's design system. Two of them, design tokens and component updates, address different problems in front-end code.

| | Design tokens | Component updates |
|---|---|---|
| Subject | The organization's theme values | Differences between package versions |
| Contents | Colors, typography, spacing, radius and shadows | Breaking changes and migration guidance |
| Question answered | Which value should this style use? | What changed between two versions, and how does code migrate? |

Design tokens concern appearance. Tseha provides them so that styling draws on the organization's real theme values instead of hardcoded ones, where a hardcoded value is one written directly into the code.

Component updates concern change over time. A breaking change is one that can stop existing code from working, and Tseha reports such changes between package versions together with guidance on migrating.

The two subjects are visible in the names of Tseha's tools, of which there are nine. Two names refer to style: `get_style` and `get_style_tokens`. One refers to updates: `get_component_updates`. The other six are `get_component`, `list_components`, `search_components`, `get_standards`, `list_packages` and `list_projects`, and their names refer to components, standards, packages and projects.